A museum's archive assistant digitizes scanned letters, a job of several minutes. In one session the transcription was delivered, but Claude asked to keep waiting and never mentioned it. The stored history shows a reply with nothing in it just before the delivery.

Async tools on the Claude API let a slow custom tool call stay open after a running result, with the output sent as a late result. On models that support async tools, the response that ends Claude's turn during such a call can be empty: its `content` has no blocks. The API accepts that empty response in `messages` followed by the late result, but Claude might then call `wait`, the wait tool, and not report the result.

A loop that stores every response needs a check that leaves an empty one out of `messages`. The late result then follows the separate handling for a left-out response, and is never joined to the call's first running result.